A user of the Claude add-ins for Excel, PowerPoint, Word and Outlook may find that a Claude pane has been signed out although nothing was done in that pane. An action in another pane on the same device can have that effect. That action also takes away the token or key that the add-in had stored, along with the sign-ins for connectors, and it erases saved Claude for Outlook conversations and writing style. The action is logging out, reached by selecting More options and then Logout.